Elena is moving her bookshop's MCP server to v2 of the MCP TypeScript SDK and has argument schemas copied from older tutorials. She wants to know which of those validation calls have new spellings. The v2 SDK uses version 4 of the Zod schema library (`zod ^4.2.0`, imported with `import * as z from "zod/v4"`) and does not support Zod 3.

The mcp-builder skill's Node/TypeScript v2 guide lists the Zod 3 APIs that Zod 4 replaced. To reject unknown keys, `z.strictObject({...})` takes the place of `.strict()`. For a TypeScript enum, `z.enum(MyTsEnum)` replaces `z.nativeEnum`. String formats now have their own functions: `z.email()`, `z.url()` and `z.uuid()` stand in for `z.string().email()` and similar calls. The guide's search schema shows the enum form:

```typescript
response_format: z.enum(ResponseFormat).default(ResponseFormat.MARKDOWN)
  .describe("'markdown' for readable text, 'json' for structured data")
```